Claude Opus 5.5 lists two cutoff dates, and they fall in the same month. Its training data cutoff is June 2026, and its reliable knowledge cutoff is also June 2026. The second term has a specific meaning on Claude Platform: it marks the date through which a model's knowledge is most extensive and reliable.